**The truncation notice names your cap**

The truncation notice is a bracketed line that the Claude Messages API appends to advice when a call to the beta advisor tool (`advisor_20260301`) hits its limit. The number in it is the cap you configured:

```text
[Advisor output truncated at max_tokens=2048.]
```

Because the line is part of the advice text, the executor model receives it in its own context. A client sees it too when the advisor returns a plaintext `advisor_result`. No notice is added unless `max_tokens` is set on the tool definition.